**Decision Guide: Missing Data and Partial Periods in report-builder**

The output template for report-builder, a skill in Anthropic's small-business plugin, tells Claude how to report when the data is incomplete.

**Was a metric's data unavailable this run?** Keep the metric in the report. Silent omission is ruled out because a missing row looks like a data problem, and the owner will go hunting for it. Show "n/a" and the reason:

```
**Labor** — n/a (QuickBooks payroll accounts unavailable this run)
```

Then gather every unavailable source, once each, at the bottom:

```
Not available this run: QuickBooks payroll accounts, Square (auth expired).
Everything else pulled clean.
```

**Does a figure cover only part of a period?** A month-to-date number set against a full prior month always looks like a collapse. There are two acceptable responses: compare like-for-like, or label the figure. The template's example states the cutoff date and uses the prior month's same-day value:

```
**Sales** — USD 21,400 month-to-date through Jul 27 (prior month same-day: USD 19,800, up 8%)
```

Claude is never to show a partial period against a full one without saying so. According to the template, that single mistake has sent owners into a panic over a number that was fine.

**Does someone want to verify a figure?** The XLSX workbook that accompanies the report has a Raw data tab for this purpose. It holds everything pulled, with nothing modified, so the business owner or their accountant can check the math.